**Can I write my own skills for Claude Code?**

*Question:* I assumed skills were something only Anthropic could add to Claude Code, and that I was stuck with whatever ships with it. Is that right?

*Answer:* That assumption is mistaken. You can write skills yourself, and Claude Code follows them when a task calls for them. The condition matters: a skill comes into play when the work at hand is the kind it fits. If you want to learn how to author one, Claude Academy (academy.claude.com) covers writing skills for Claude Code in its "Build with Claude" collection, which also teaches the core Claude Code workflows.